`list`, a subcommand of the `sra_geo_fetch.py` script in the nextflow-development skill of Anthropic's bio-research plugin, prints the individual runs of a GEO study. Adding `--filter` restricts the listing by data type. The first command below is the general form, and the second limits study GSE110004 to "RNA-Seq:PAIRED" data.

```bash
python scripts/sra_geo_fetch.py list <GEO_ID>

# Filter by data type
python scripts/sra_geo_fetch.py list GSE110004 --filter "RNA-Seq:PAIRED"
```